# Review comments on a Compose change for a Java build agent

A pull request for self-hosted Claude Managed Agents on Docker Compose turns on the egress gateway, the `cma-egress` proxy that swaps a sandbox's placeholder for a real secret. The agent is meant to call GitHub, call a second service with an API key, and build a project with Maven. The request adds this to `.env`:

```bash
CMA_EGRESS__ALLOWED_HOSTNAMES=api.github.com
COMPOSE_FILE=docker-compose.yml:docker-compose.egress.yml
```

**Comment 1: the host list is too short.** Only `api.github.com` is reachable, so calls to the second service will come back from the gateway as `403` errors. Add its exact public hostname after a comma, with no wildcard. The new host takes effect once the change is applied with `docker compose up -d`. A Kubernetes deployment would follow its procedure for applying a change to the settings file instead.

**Comment 2: the key is in the wrong place.** The agent's script passes the second service's key as a query parameter. The gateway never substitutes a value in a URL or a request body, so the key has to travel in a header. By default it fills in `Authorization` and nothing else. If the service expects a different header, name it together with `Authorization` in `CMA_EGRESS__SWAP_HEADER_NAMES` in `.env`. The underlying server setting is `egress.swap_header_names`.

**Comment 3: the Maven build will have no network.** With the gateway on, it is the sandboxes' sole route to the internet, and programs locate it through `HTTPS_PROXY` and related variables. Java tools such as Maven and Gradle don't read those variables, so they reach nothing. Adding their download hosts to the list doesn't change how they look for a proxy.